**The four `GET` endpoints for project tags**

List Project Tag Keys, Get Project Tag Key, List Project Tag Values and Get Project Tags make up the read side of project tags, a beta feature of the Claude Admin API (header `ce-project-tags-2026-10-09`). They return, in that order, the organization's tag keys, one tag key, one key's values and one project's tags. Each path follows `https://api.anthropic.com/v1/organizations/apps`:

```
GET /project_tag_keys
GET /project_tag_keys/{project_tag_key_id}
GET /project_tag_keys/{project_tag_key_id}/values
GET /projects/{claude_project_id}/tags
```